**Which headers does the group members call take?**

*Question:* I'm new to the Claude API and am wiring up an HTTP client to list the members of a compliance group. What headers are defined for that request? I assumed `x-api-key` is always mandatory.

*Answer:* Two request headers are listed for the List Compliance Group Members endpoint, `GET /v1/compliance/groups/{group_id}/members`. The first is `anthropic-version`, a string. The second is `x-api-key`, also a string, and on this endpoint it is marked optional, so your assumption doesn't hold here. `anthropic-version` carries no optional marking. The example request for the endpoint sets the version to `2026-10-21`, leaves out `x-api-key` and passes its key in an `Authorization` header:

```bash
curl https://api.anthropic.com/v1/compliance/groups/$GROUP_ID/members \
    -H 'anthropic-version: 2026-10-21' \
    -H "Authorization: Bearer $ANTHROPIC_COMPLIANCE_API_KEY"
```